**Q: How do I get a list of the files belonging to one Managed Agents session in C#? I thought the beta methods set their headers for me, so do I need to pass anything extra?**

Filter the file listing by session with `ScopeID`, and pass the beta value yourself for this call:

```csharp
var files = await client.Beta.Files.List(new() { ScopeID = session.ID, Betas = ["managed-agents-2026-04-01"] });
await foreach (var file in files.Paginate())
    Console.WriteLine($"{file.ID} {file.Filename}");
```

Methods under `client.Beta` in the Claude C# SDK do add their own beta header, but the `ScopeID` parameter needs `managed-agents-2026-04-01` supplied in `Betas`. Set `ScopeID` to the Claude Managed Agents session's ID, then walk the results with `await foreach` over `files.Paginate()`.